**Since Anthropic itself runs Claude in Microsoft Foundry, do I get the full 128 MB for Messages there?**

You don't. The 128 MB maximum for Messages and Token Counting requests applies to the first-party Claude API at `https://api.anthropic.com`. Microsoft Foundry supports Messages and Token Counting requests of up to 32 MB, even though Anthropic operates it. The same 32 MB ceiling holds on the other two Anthropic-operated cloud platforms, Claude Platform on AWS and Claude Models on Google Cloud (Anthropic managed). A request between 32 MB and 128 MB fits on the first-party API but is too large for any of the three. Your platform's documentation has the current values.